Samir's team has a custom skill named `release-notes` that he normally triggers by hand in a Claude Code session. He now wants a pipeline step to run it, and he has been pasting the skill's instructions into a prompt as a workaround.

The copy isn't needed. In `-p` mode, Claude Code's non-interactive mode, user-invoked skills and custom commands work. The prompt has to start with the slash and the name, in the form `/skill-name`:

```bash
claude -p "/release-notes"
```

Two limits apply to what Samir can call this way. Skills that come from MCP servers aren't supported in `-p` mode. Built-in commands that only run in the terminal interface, such as `/login`, aren't available either, so his pipeline can't use that command to sign in.